**So Claude Code shows me a plan, and it's close but not quite what I want. If I reject it, is there any way to explain what's wrong rather than just saying no?**

There is. Claude Code 2.0.57 added a feedback input that is available when you reject a plan, and its purpose is to let you tell Claude what to change. The rejection can therefore carry your corrections with it.

If you work in VS Code, the same release brought a second improvement there: streaming message support, which displays responses in real time.